Lagging indicators, in the write-spec skill of Anthropic's product-management plugin, are success metrics that take weeks to months to develop. Five are listed. Retention impact asks whether the feature improves user retention, and revenue impact asks whether it drives upgrades, expansion or new revenue. NPS or satisfaction change concerns how users feel about the product. Support ticket reduction concerns support load, and competitive win rate asks whether the feature helps win more deals.